**Unfinished server calls in a conversation that uses async tools**

Async tools on the Claude Messages API let an application answer a slow custom tool call at once, with a `tool_result` block whose `status` is `"running"`. The real outcome follows later in a second `tool_result` for the same call, known as a late result. The feature needs no beta header of its own.

Calls to server tools, calls through the MCP connector, and calls made through programmatic tool calling can never be async. All three features can still share a request with async custom tools, provided that the application follows some rules about what it sends next.

The rules start with recognizing an unfinished call. A response may contain a `server_tool_use` or `mcp_tool_use` block that has no result. To check, take the block's `id` and look for a later block in the same response that carries that value as `tool_use_id`. If there is none, the call is still pending, and the API runs it when the next request arrives.

The response's `stop_reason` then decides how that next request is built:

1. With `pause_turn`, the response goes back to the API as the last entry in `messages`, with no `user` message following it. A late result that is ready waits until a response arrives that isn't paused.
2. With `tool_use`, a single `user` message answers the response's `tool_use` blocks, as in any tool loop. The first result for a new call may be a running result, and late results for earlier calls may travel in the same message.
3. With any other value, `max_tokens` for example, the response is left out of `messages`.

A pending server or MCP call therefore doesn't have one fixed follow-up. The application reads both the blocks and the `stop_reason` before it assembles the next request.